A front-end developer is working with Claude in his terminal and wants to see a settings screen laid out visually before he builds it. He would like to stay in the session he has open.

Anthropic's Claude Design works from a Claude Code session, on desktop or from the terminal. He can simply ask Claude to turn his idea into a design. He can also use a command that creates, edits, and syncs design projects:

```
/design
```

A second command serves a different purpose. To pull his design system in from Claude Code to Claude Design, he uses:

```
/design-sync
```

With a design system in place, Claude builds with his team's real components.